`disableDeepLinkRegistration`, `microsoftAuthBroker`, `userContentRendererUrl`, `inferenceFoundryTenantId`, `inferenceFoundryClientId`, `inferenceCredentialHelper`, `inferenceBedrockProfile`, `inferenceBedrockAwsDir`, `inferenceBedrockAwsCliPath`, and `inferenceVertexCredentialsFile` are Claude Desktop configuration keys that became deliverable by a bootstrap server in v1.25927.0 (2026-08-04), as part of the changes for third-party (3P) deployments. The TTL, timeout, and silent-refresh keys of `inferenceCredentialHelper` were included. Keys that name a local executable go through the one-time user consent prompt for settings that run local commands.